An internal login service at a textile mill has always been reached over plain HTTP, and the production-report agent on self-hosted Claude Managed Agents 0.16.0 trusts it. The administrator wonders whether the upgrade will tolerate that.

It won't. When upgrading from 0.17.0 or earlier, an `issuer_url` that starts with `http://` prevents the new release from starting. Only the quickstart's mock sign-in provider is exempt.

After confirming that callers keep the same subjects at the HTTPS address and adding the HTTPS URL to rules in other services, the administrator makes the switch on the running release. The identity provider's `iss` claim and the server's `issuer_url` have to change at the same time, because the server refuses all of that provider's tokens while the two differ. The last step is copying the same `issuer_url` into the new release's settings.